Filling an existing PowerPoint template with figures from an Excel workbook or CSV file is a different job from building a new presentation. For investment banking pitch decks, Anthropic's anthropics/financial-services repository covers the first job with a skill called pitch-deck, which is part of the pitch-agent plugin. The skill applies when a user hands over a template or wants data moved into slide layouts that already exist, and it is not meant for decks made from scratch. Its instructions are in `plugins/agent-plugins/pitch-agent/skills/pitch-deck/SKILL.md`.